Quoting a CSV value under RFC 4180 does not by itself stop a spreadsheet from running it, since a leading `=` is still interpreted. That matters for litigation charts that copy text verbatim from deposition transcripts, discovery productions, scraped web pages, third-party prior art, competitor product manuals or opposing counsel's contentions. Text like `=cmd|...!A1`, `+WEBSERVICE(...)` or `=HYPERLINK(...)` could run when an attorney opens the file, enabling data exfiltration or remote code execution. The `/claim-chart` skill in Anthropic's claude-for-legal repository gives this warning as the reason it prefixes such cells with an apostrophe.